Financial services and coding are the two fields for which Anthropic's GitHub prompting course sets exercises on complex prompts. Ahead of those exercises, the same chapter treats a chatbot prompt built from scratch and complex prompts for legal services. All four topics belong to Building Complex Prompts (Industry Use Cases), the ninth chapter of the Prompt Engineering Interactive Tutorial, which was written for models since retired.